Anthropic's Development Partner Program is an opt-in exception to the company's default handling of commercial data. That default is that Anthropic does not train its models on the data customers generate while using its commercial products, such as Claude Enterprise and the Claude API. An eligible organization enrolled in the program has chosen to let Anthropic use its Claude Code sessions to improve Anthropic's services, including through model training. Accounts on a zero data retention agreement are not eligible.